**Headers for Download file content**

The Claude Compliance API's "Download file content" endpoint, `GET /v1/compliance/apps/chats/files/{claude_file_id}/content`, lists two request headers. `anthropic-version` is a string, for example `2026-10-21`. `x-api-key` is also a string, and it is marked optional. A request can leave out `x-api-key` and send a Compliance API key as a bearer token in an `Authorization` header, alongside the version header:

```bash
-H 'anthropic-version: 2026-10-21' \
-H "Authorization: Bearer $ANTHROPIC_COMPLIANCE_API_KEY"
```